`project` and `workspace_id` are the two constructor values a Python application supplies when it migrates from Vertex AI to Claude Models on Google Cloud (Anthropic managed). They come after the first-time setup and a grant of `roles/claude.user`, together with swapping `AnthropicVertex` for the beta client below. Older model IDs also change: the `@` before the date becomes a hyphen. Data-location needs get checked before any of this, because Vertex AI's regional and multi-region endpoints have no counterpart.

```python
from anthropic import AnthropicGoogleCloud

client = AnthropicGoogleCloud(
    project="<project-id>",
    workspace_id="wrkspc_...",
)
```